Elijah is finishing a client library for a game studio. His last task covers the revisions of remembered notes: browsing them, opening one and blacking one out. He guessed that they sit under each note's URL, and he guessed wrong.

In the beta Bedrock API, documented in the Claude Platform docs, these revisions are memory versions, and their path hangs directly off the memory store:

```
GET  /anthropic/v1/memory_stores/{memory_store_id}/memory_versions
GET  /anthropic/v1/memory_stores/{memory_store_id}/memory_versions/{memory_version_id}
POST /anthropic/v1/memory_stores/{memory_store_id}/memory_versions/{memory_version_id}/redact
```

The first call is List Memory Versions, and the second, Retrieve a Memory Version, adds `{memory_version_id}`. The third is Redact a Memory Version, a `POST` to the version's path with `/redact` appended. None of the three paths contains a `{memory_id}`, so Elijah removes it from his URL builder.